Omar traces a long agent turn for a hardware store and sees that the final round, where the agent is no longer allowed to call tools, carries no conversation cache mark. He asks whether caching has stopped there.

Only partly. Anthropic's commerce-agents reference agents skip the rolling marker (the breakpoint on the newest persisted message) on the capped last round, whose `tool_choice` is `none`. On an earlier model, before 5.5, they also skip it on a first round forced by a grounding rule.

The reason is that `tool_choice` keys the messages span of the cache. An entry written under either setting is one that no `auto` round would ever read. The system and tool spans still hit the cache on those rounds. The skips live in `build_request_messages` and the loops' `rolling_breakpoint=` argument.